**The `BetaMessageNewParams` field of the runner parameters**

`BetaMessageNewParams` is the field of `anthropic.BetaToolRunnerParams` that contains the request settings for the Anthropic Go SDK's beta tool runner. `Model`, `MaxTokens` and `Messages` are written inside it. `MaxIterations` is its sibling, one level up in the outer struct.

```go
anthropic.BetaToolRunnerParams{
    BetaMessageNewParams: anthropic.BetaMessageNewParams{
        Model:     "claude-opus-5-6",
        MaxTokens: 16000,
        Messages: []anthropic.BetaMessageParam{
            anthropic.NewBetaUserMessage(anthropic.NewBetaTextBlock("What's the weather in Paris?")),
        },
    },
    MaxIterations: 5,
}
```